Never reusing an image tag is the price of letting sandboxes start while your registry is down. In self-hosted Claude Managed Agents on Kubernetes, the default makes sandbox startup depend on the registry being up. You can tell the sandboxes chart to accept images already on the nodes, but a new image pushed under an existing tag then leaves the nodes on the old one. The option is `IfNotPresent`, assigned to `image.pullPolicy` in `cma-values.yaml`.